Before touching any architecture, a product manager at a furniture retailer asks how her team will know whether combining its specialist bots made things better or worse. Anthropic's article "Building agents: When to fold subagents into your main agent loop" says the first step of migrating from a multi-agent system to a single agent loop is building an eval set, a collection of test tasks that shows whether a subagent should be folded in. The structure Anthropic has seen work has two layers. A central team owns one shared end-to-end set. Each skill ships with a smaller eval set written by the team that owns that skill. She need not wait for hundreds of cases: Anthropic says even 10 golden examples are enough to start.